Teams on Claude Models on Google Cloud (Anthropic managed) may want OpenTelemetry traces delivered to the observability platform they already use, and the telemetry destinations API provides the endpoints for that. They may also have reporting code written for the legacy Usage and Cost API. Its usage endpoint is among the Admin API calls available there, at `/v1/organizations/usage_report/messages`.